The on-call engineer for a Claude-based translation checker has started ignoring her alerts. The nightly quality score moves a little most days, and she gets paged every time it dips.

Nightly monitoring for drift, the slow loss of accuracy as real inputs change, should alert only on a real drop. Claude Academy's lesson on evals in production defines that as a night's score more than two standard deviations below the trailing baseline, which is the average of recent nights. Two standard deviations is a bigger change than a normal night brings, so ordinary movement stays quiet.

To apply it, she averages the scores from recent nights' graded samples of live traffic, compares tonight's score with that average, and alerts only past the cutoff. The figure of two standard deviations is a starting point, and she can tune it for her own traffic.